**`credential_host_restricted` with no matching entry in the API**

`credential_host_restricted` on a credential request can come from a domain entry that you won't find through the Claude Tag API, which is in beta for Claude Enterprise organizations only. The status `400` error means that an entry blocks one of the credential's hosts or its token endpoint, but the API doesn't list Bundles that Claude Tag manages. Look for the entry in claude.ai next. If it isn't there either, ask your Anthropic account team.